On the roadmap for a public library's reading-recommendation agent is an internal admin page: staff would browse what the agent remembers, fix mistakes, and see older revisions. The team assumes it must build this because the agent runs on its own servers.

Claude Managed Agents (beta) already covers it. For memory stores attached to sessions in self-hosted sandboxes, memory versions, redaction, and viewing or editing memories in the Claude Console all behave as they do for cloud sessions. Staff can correct a wrong note in the Console.

To see when the agent consults or updates a memory, the team watches the session's event stream, where memory reads and writes show up as ordinary tool events. A `write` or `edit` event reflects only the local copy, so the store shows that change after the worker uploads it.